# Exercises: what does this label actually identify?

Each exercise presents a value from Compliance API session data, available to Claude Enterprise organizations, and asks what can be concluded from it.

**Exercise 1.** A session from the local session endpoints has `product_surface` `claude_in_chrome`. Where did it come from?

*Answer.* From Claude in Chrome, the browser extension for talking to Claude in a side panel. It ran on the user's machine, either in the classic side panel (the name of the panel version that works this way) or from a scheduled shortcut, which is a saved prompt running on a schedule.

**Exercise 2.** No `claude_in_chrome` sessions appear for last month. Was the extension unused?

*Answer.* That doesn't follow. Local sessions aren't captured while HIPAA readiness is enabled for the organization or while zero data retention (ZDR) is in effect for them. The conversations may also have run as Cowork sessions in the cloud or as chats in the unified Claude experience.

**Exercise 3.** A remote session has `product_surface` `cowork_remote`. Did it start in the side panel?

*Answer.* Possibly, but no field says so, and chats from the chat endpoints are equally unmarked. Full coverage of the extension requires all `cowork_remote` sessions and all chats in addition to the local sessions.

**Exercise 4.** In a Claude Tag transcript, the first `user` message consists solely of a `text` block enclosed by `<session-context nonce="...">` and a closing tag with the same `nonce` attribute. Is it malformed, and did Anthropic write it?

*Answer.* The shape is normal for Claude Tag and the new projects experience. The tag holds session instructions and context, such as a project's instructions and memory, usually opens the first `user` message, and can be all of it. Authorship stays unproven, since a person can type the same tag.